An eleventh OTLP endpoint can't be added to a Claude organization that already has ten set up for OpenTelemetry spans, even when some of the ten are switched off. Enabled and disabled entries are counted alike. Each entry may have as many as 1,000 selected workspaces. Those numbers, 10 and 1,000, are the Claude API's limits on destinations per organization and on workspaces selected per destination.